`ZOOM_APP_CLIENT_ID`, `ZOOM_APP_CLIENT_SECRET` and `ZOOM_APP_REDIRECT_URI` are the three `.env` keys marked as required in the Zoom Apps SDK environment variables reference. That reference belongs to the partner-built Zoom plugin in Anthropic's knowledge-work-plugins GitHub repository. Each key has its own job in a Zoom App: the client ID serves OAuth and app identity, the client secret serves the OAuth token exchange, and the redirect URI is the OAuth callback URL.

```
ZOOM_APP_CLIENT_ID=
ZOOM_APP_CLIENT_SECRET=
ZOOM_APP_REDIRECT_URI=
```